**Treating only `AlreadyExists` as a successful submit**

A redelivered spawn request should succeed quietly, while every other refusal goes to stderr with exit 1. This snippet from a shell `spawn-runner` hook, which starts on-demand runners, does both, provided `job.yaml` contains nothing but the workload:

```bash
if ! out=$(kubectl create -f job.yaml 2>&1); then
  case "$out" in
    *AlreadyExists*) ;;
    *) printf '%s\n' "${out:-kubectl create failed}" >&2; exit 1 ;;
  esac
fi
```

For errors that retrying cannot clear, a hook-defined `permanent` function, which prints the reason and exits 2, is called instead. In Claude Code self-hosted environments, a public beta for Team and Enterprise plans, the duplicate signals a redelivery because the workload's name is built from `CLAUDE_RUNNER_ORDER_ID`.